**Would it be simpler to have our account team confirm "no PHI" for our existing org instead of doing it in the portal? We hold a BAA with Anthropic plus Legacy ZDR and want EFS.**

Don't use either channel. When a company has both a Business Associate Agreement (BAA) with Anthropic and Legacy Zero Data Retention (ZDR), it shouldn't confirm that its current organization is free of protected health information (PHI). That holds for the Verification Portal, Anthropic's site for applying to programs, and equally for a confirmation made through your account team.

The route for your combination is to use Enterprise Frontier Safeguards (EFS, in beta) in a new organization rather than in the current one.